A half-empty listing appeared on a classifieds site after a bike-resale helper missed the description box but pressed on with typing and hitting Enter. Its executor, the code that drives the browser, logs errors and continues with the next step.

That policy doesn't suit Claude's browser use tool (`browser_toolset_20260801`). When `claude-opus-5-6` returns several calls in one turn, called a batch action, it has planned them assuming that each earlier action succeeds. Typing makes sense only if the click worked, and these actions have real effects on live pages. After the first failure, the executor must skip whatever remains.

Skipping means not running, and it still requires a reply. Each skipped block gets a `tool_result` with `is_error: true` and the text `Not executed: an earlier action in this turn failed.` An unanswered call makes the API reject the next request.